To turn a general-purpose agent into a specialist in Claude Managed Agents, a developer supplies it with domain workflows, context, and best practices packaged as reusable resources on the filesystem. These resources are called skills, a beta feature. Relevance to the current task is what triggers their use: the agent picks them up automatically, and the mechanism is identical for all skills, regardless of type.